The MES (manufacturing execution system) category in the Claude for Manufacturing plugin's `known-systems.md` covers Tulip, Plex MES, Aegis and Critical Manufacturing, "plus a great deal of homegrown." Cloud products in this group have APIs, whereas homegrown software usually means working from a database or an export. In the file's registry of access tiers, Tulip sits at Tier 3 with an API available. Homegrown MES is rated Tier 4 or 7, and the customer's own developer is called the only reliable source of truth for it.